**In the claude-cookbooks summarization Promptfoo setup, the prompts and test cases live in their own files and get pulled into the config, right?**

That's right. The summarization evaluation in Anthropic's claude-cookbooks repository imports its prompts from the `prompts.py` file and its test cases from `tests.yaml`, and `promptfooconfig.yaml` is the file that imports both. The test cases specify the inputs and the expected outputs for the evaluations. A separate tests file is a choice and not a requirement: test cases can also be defined directly in `promptfooconfig.yaml`, but this example keeps them in `tests.yaml`.